**Do hooks in a project subagent's frontmatter get the same trust treatment as hooks in `settings.json`?**

No, Claude Code handles the two differently. Hooks declared in the frontmatter of a project subagent are subject to a stricter workspace trust rule than hooks defined in settings files.

For comparison, the settings-file rule depends on the session type. An interactive session holds those hooks back until you accept the workspace trust dialog for the folder or for a parent directory whose trust extends to it. A non-interactive session, such as a `claude -p` run, skips the dialog and treats the folder as trusted. Since the subagent rule is tighter, seeing a settings-file hook run in a folder doesn't tell you that a project subagent's frontmatter hook will run there too.